Claude API Workload Identity Federation (WIF) with Microsoft Entra ID has prerequisites in both Azure and Anthropic:

* An Azure subscription in which you may assign managed identities, or configure Entra Workload Identity on Azure Kubernetes Service (AKS).
* Permission to create one app registration and service principal in the Entra tenant.
* The tenant ID, shown in the Azure portal under **Microsoft Entra ID → Overview → Tenant ID**.
* Permission in the Claude Console to create service accounts, federation issuers and federation rules for your Anthropic organization.